The Finance Toolkit plugin, listed in the Claude marketplace, uses OAuth for authentication. Its listing says that users authenticate once and that no key is stored on the server. The statement follows directly after the listing's requirement for a Financial Modeling Prep API key, which the plugin needs in order to access 30+ years of financial data.